**Can I stop Claude Code from reading or writing outside my working directories if my company's managed config has those blocks turned off?**

Yes, provided your version is recent enough. Two permission keys are exceptions to managed precedence, meaning Claude Code accepts their strict value even when your organization's managed source says `false`:

- `permissions.blockReadsOutsideWorkingDirectories`: `true` is honored from any scope, on v2.1.257 or later.
- `permissions.blockWritesOutsideWorkingDirectories`: `true` is honored from any scope, on v2.1.314 or later.

Since any scope counts, your user file, the shared project file, or the project local file will do. For example, in `.claude/settings.local.json`:

```json
{
  "permissions": {
    "blockReadsOutsideWorkingDirectories": true,
    "blockWritesOutsideWorkingDirectories": true
  }
}
```